**Q: What imports and matplotlib defaults does the data-visualization skill in knowledge-work-plugins start from?**

**A:** The skill in Anthropic's Data Analyst plugin imports matplotlib.pyplot, matplotlib.ticker, seaborn, pandas and numpy. It applies the `seaborn-v0_8-whitegrid` style and updates `plt.rcParams`: a (10, 6) figure, dpi 150, font size 11, bold axis titles at 14, axis labels at 11, tick labels and legend at 10, and figure titles at 16.

```python
import matplotlib.pyplot as plt
import matplotlib.ticker as mticker
import seaborn as sns
import pandas as pd
import numpy as np

plt.style.use('seaborn-v0_8-whitegrid')
plt.rcParams.update({
    'figure.figsize': (10, 6),
    'figure.dpi': 150,
    'font.size': 11,
    'axes.titlesize': 14,
    'axes.titleweight': 'bold',
    'axes.labelsize': 11,
    'xtick.labelsize': 10,
    'ytick.labelsize': 10,
    'legend.fontsize': 10,
    'figure.titlesize': 16,
})
```